**Q: My eval just gave a really odd result. My gut says it's more likely a bug than a discovery about the model. Fair?**

That matches the view in `audit.md`, the audit guide of the eval-audit-and-sweep skill in Anthropic's anthropics/cwc-workshops repository. It says that in practice the most surprising eval results usually turn out to be bugs in the eval rather than facts about the model. The guide draws a practical conclusion from this: an hour of auditing upfront routinely saves days of chasing phantom differences. The word is "usually", so a surprising result can still be real, but the guide's advice is to check that the eval itself is sound before trusting it to tell you which model or configuration is better.